# Release checklist: desktop automation on Claude Haiku 5.5

Go through these boxes before shipping a Messages API computer use integration that previously ran on Claude Haiku 4.5.

- [ ] **The old tool is gone.** No request declares `computer_20250124`, since Claude Haiku 5.5 responds to it with a 400 error.
- [ ] **The toolset is declared.** The `tools` entry is `{"type": "computer_toolset_20260801"}`. Deployments on Amazon Bedrock have an alternative, because Claude Haiku 5.5 there also accepts `computer_20251124` alongside the `computer-use-2025-11-24` beta header.
- [ ] **The old computer use header is removed.** Toolset requests no longer send `computer-use-2025-01-24`.
- [ ] **The agent loop is updated.** The remaining request and agent-loop changes for migrating from `computer_20251124` to the toolset have been applied.
- [ ] **Zoom matches the environment.** The toolset enables zoom by default. An environment with no zoom implementation turns it off:

```json
{
  "type": "computer_toolset_20260801",
  "configs": { "zoom": { "enabled": false } }
}
```

- [ ] **The streaming header is replaced.** Combining the `fine-grained-tool-streaming-2025-05-14` beta header with a toolset entry yields a 400 error. Each user-defined tool that needs fine-grained streaming sets `eager_input_streaming: true` in its place.
- [ ] **Image size has been reviewed.** Claude Haiku 5.5 uses the high-resolution image tier and downscales only past 2,576 pixels on the long edge or 4,784 visual tokens. The standard tier of Claude Haiku 4.5 and earlier Haiku models downscales past 1,568 pixels or 1,568 visual tokens. A 2,000 by 1,500 pixel image consequently costs about 2.5 times the visual tokens on Claude Haiku 5.5.